"Rate Limit Use + Caching - Input Tokens" is a chart on the Usage page of the Claude Console (platform.claude.com/usage). It displays three things together: the hourly maximum number of uncached input tokens per minute (ITPM), the cache rate, and the current ITPM rate limit. Cache rate here means the percentage of input tokens read from the cache. The chart sits in the per-model rate limit use section, which Developer, Billing, and Admin users can see.